A customer communications writer can describe her company's colors easily, but she struggles to put its voice into words that Claude could work from.

The applying-brand-guidelines example skill in Anthropic's claude-cookbooks repository, a package of brand instructions for Claude, names four qualities and glosses each. Professional means formal but approachable. Clear means avoiding jargon and using simple language. Active means active voice and action-oriented writing. Positive means focusing on solutions and benefits.

The skill also supplies standard phrases for its sample company, Acme Corporation. Openings include "At Acme Corporation, we...", "Our commitment to innovation..." and "Delivering excellence through...". Closings include "Thank you for your continued partnership.", "We look forward to serving your needs." and "Together, we achieve excellence." The pattern she can take from it is a short list of defined qualities paired with exact wording for the start and end of a document.